"We waited until the history was compacted, so why the 400?" asks the developer of a genealogy research agent on Claude Fable 5.2. The agent compacts at a token threshold, rewrites its system prompt on the next request, and passes Claude's earlier thinking blocks back.

The error comes from the prefix check, which can reject a request that edits the system prompt or `tools` on models that run it. Anthropic tested this case on Claude Opus 5.5 and Claude Fable 5.2. Requests that edited either field and sent earlier thinking blocks back received the 400 error, including when they were the first request after a compaction at a token threshold.

The fix is to leave the system prompt and `tools` as they were and to deliver the change in `messages`, where the platform supports it.